**Two admins update the same Claude Tag Bundle through the API. Which change sticks? And why would an update come back with a 400?**

The later of the two updates wins. That rule holds for three endpoints in Anthropic's beta organization API:

- Update Bundle: `POST /v1/organizations/claude_tag/bundles/{bundle_id}`
- Update Bundle Plugins: `POST /v1/organizations/claude_tag/bundles/{bundle_id}/plugins`
- Update Bundle Repositories: `POST /v1/organizations/claude_tag/bundles/{bundle_id}/repositories`

One cause of a 400 is shared by all three. Some Bundles are managed in claude.ai, and an update of such a Bundle through any of these endpoints returns 400.